`ANTHROPIC_FOUNDRY_RESOURCE` has a limit worth knowing in the Anthropic CLI (`ant`): set on its own, it does not select Microsoft Foundry. Selection requires one of three other inputs, namely the `ANTHROPIC_FOUNDRY_API_KEY` variable, the `ANTHROPIC_FOUNDRY_AUTH_TOKEN` variable, or the `--foundry-resource` flag. This Foundry step of the credential order exists in `ant` 2.6.0 or later, and it applies only if no earlier credential source has matched.